**Anticipating surges to plan staffing, supplies and outreach**

Planning staffing, supplies and outreach around a surge in illness depends on seeing it in time. One such surge was the February 2026 respiratory infection spike, which was traced to unusually warm, dusty harmattan winds arriving ahead of the usual seasonal peaks. Anthropic's case study reports that the health team that caught it, the International Rescue Committee's (IRC) team in Burkina Faso, is now able to anticipate surges and plan for them. The capability comes from multi-month trend analysis in the dashboard the IRC built with Claude.